Every afternoon Marcus repeats the same routine on his inventory script. He copies a function from his editor into Claude.ai, reads the suggested fix, pastes it back into the file, runs the script, and then copies the error message into the chat again. With a change that touches several files, the shuttling takes longer than the thinking.

Claude Code removes that back-and-forth. Unlike Claude.ai, Claude Code has direct access to Marcus's files, his terminal, and his entire codebase. He no longer has to carry code and errors between windows, because Claude Code goes in and does the work itself. Marcus tells Claude Code what is wrong with the inventory script, and it reads the relevant files, makes the edits in place, and runs the commands in his terminal.